Amara is shopping for a commercial oven for her bakery and has five product pages open. Her method so far is to flip between tabs and scribble wattage and dimensions on an order pad.

The side panel of Claude in Chrome, an extension for Google Chrome on paid plans, suits this kind of in-the-moment browsing. She clicks the Claude icon in the Chrome toolbar, and Claude opens right next to the page. It sees what is on the page and can read, click, type, navigate, and fill forms, so she never leaves the browser window.

She can ask Claude to summarize or compare what's open across her tabs, pull details off a page into a note, doc, or form, or walk through a task on a site step by step while she watches. Letting Claude act on websites still carries risk.